**Q: How does the product-legal plugin learn how much launch risk our leadership tolerates, and which commands use that?**

One input is the set of risk-appetite questions in Part 1 of the `cold-start-interview` skill (product-legal plugin, Anthropic's anthropics/claude-for-legal repository). They feed `/launch-review` and `/is-this-a-problem` by setting what counts at your company as a P0 blocker, meaning an issue that blocks a launch, versus an FYI. The interview asks where leadership sits on a "conservative / middle / aggressive" scale and whether any category differs, for example aggressive on pricing experiments but conservative on anything touching children. It also asks whether the posture is "move fast and defend later" or "get it right before we ship," and whether that varies by product area.